**Charging app usage to the customer's own Claude organization**

A company that already pays Anthropic directly for API usage may also use a third-party app built on Claude. Since November 17, 2026, that company has had a way to pay for the app's Claude usage through its own Claude organization. Paying Anthropic directly for API usage is the stated condition for a customer's organization. The Claude Platform feature is called Linked billing, and it launched in beta behind the `user-profiles-billing-2026-10-01` beta header.